Swapping an animation for a PNG of its opening frame leaves the input token count unchanged on the Claude API. The later frames play no part, so a bug report whose important moment appears midway through the animation would not have that moment used. The reason is how the API's vision input handles animated GIFs: it takes the first frame and no other.